The `type` member of the Claude Messages API browser toolset (`browser_toolset_20260801`) has its own key in the toolset's `configs` object, separate from the entry's top-level `type` field that identifies the toolset. Setting `enabled` to false under that inner key withholds the member from the schema served to the model. Every member with no key in `configs` stays on its defaults.

```json
{"type": "browser_toolset_20260801", "configs": {"type": {"enabled": false}}}
```